A proposal to change the Model Context Protocol (MCP) that has no sponsor is closed after 6 months. The status for a Specification Enhancement Proposal (SEP) in that position is Dormant. Its definition rests on the missing sponsor and the 6-month closure. Rejection by the Core Maintainers and withdrawal by the author are covered by two other statuses, Rejected and Withdrawn.